HCLTech is a global technology company. Anthropic's partnership announcement of October 21, 2026 gave its size as more than 230,000 people and its reach as 60 countries. The same announcement named HCLTech a Global Premier Partner, the top tier of the Claude Partner Network, and said the company would build agentic solutions on Claude for its clients.